Conversation Starters in the Sales/BD template of the S&P Global plugin's tear-sheet skill are tailored according to what the user has said about their own offering. If the user described the product or service they are selling, Claude is told to connect the prospect's priorities to that offering. If not, the starters, which are 2-3 suggested questions for a client meeting, stay grounded in the prospect's strategic themes but remain generic in solution framing.